**Q: My edit tool reports success in the MCP Inspector. How do I check that the document really changed?**

Run a second tool afterward. The MCP Inspector, included with the Python MCP SDK, lets you test several tools in sequence to verify that they work together. Take a server with `edit_document` and `read_doc_contents` tools. First run `edit_document` with `doc_id` set to `deposition.md`, `old_str` set to "This" and `new_str` set to "A report"; the inspector shows "Tool Result: Success". Then run `read_doc_contents` with the same document ID. In this example the returned text starts with "A report deposition covers", which confirms that the edit was applied. The button for each run is "Execute Tool" in version 2 and "Run Tool" in version 1.